**What are my choices for how talkative Claude is in a Slack channel?**

Claude Tag gives every channel a setting called **How Claude participates**, which controls when Claude replies to that channel's messages. It has four options:

- **Only when @-mentioned**: Claude waits for a person's mention, though it can reply unmentioned in threads it's already part of.
- **Respond automatically**: the default. Claude may reply to messages it judges warrant a reply.
- **Always awake**: the same replies as **Respond automatically**, and Claude keeps reading however quiet or busy the channel gets.
- **Start a thread session for every top-level message**: Claude opens a working session (a thread where it handles a task) under a workspace member's new top-level message, tagged or not. Some messages don't start one.